**Decision Guide: How the tax-season-organizer Example Classifies a Payee**

The tax-season-organizer skill in Anthropic's Small Business plugin comes with a worked 1099 example for tax year 2024. The questions below reflect how that example sorts its sample payees. They describe the example's treatment and are not tax advice.

**1. Does the combined total reach USD 600 for services?**
The total that counts is the sum across payment systems. A contractor who received USD 550 in QuickBooks and USD 480 in PayPal is under the line in each, yet the combined USD 1,030 gets him flagged. At USD 600 or more for services, the example calls for Form 1099-NEC. Its shipping vendor, paid USD 320, is marked not required, with the added note that goods and shipping are exempt.

**2. Does the name suggest a corporation?**
If it does, the payee remains on the list as a 1099-NEC candidate and no exemption is assumed. Spark Digital Inc. (USD 6,000) is noted as likely corp-exempt because of "Inc." Apex Web Solutions (USD 15,200) may be a corporation, judging by "Solutions." The accountant is asked to confirm both.

**3. Is a W-9 on file?**
A W-9 is the IRS form that the business collects from a contractor. The example counts it as on file when QuickBooks holds an EIN for the vendor. Otherwise the contractor goes on the "Missing W-9 action list" and has to supply the form before the business can file. The list links to https://www.irs.gov/pub/irs-pdf/fw9.pdf.

**4. Is the payee's full legal name known?**
Northwind Design was paid only through PayPal, and its full legal name is unknown. In that case the name must be obtained first and the W-9 collected afterward.